Adaptive thinking and extended thinking are two different thinking modes in Claude models. Under adaptive thinking, the model itself decides how much to think, and the effort parameter steers that decision. Claude Opus 4.8 is one model that uses it. Extended thinking names the manual mode on earlier Claude models, which is controlled with `budget_tokens`.